Fallback credit, a Claude Platform beta (header `fallback-credit-2026-07-01`), carries no charge of its own. It works by repricing part of a retry. When a refused request is retried on another model, called the fallback model, the tokens that the refused request read from its cache are billed at the fallback model's cache read price, not its cache write price. All other parts of the retry are billed at the usual model prices.